**Who else has to hear about it when I move our self-hosted Claude Managed Agents server to a newer release? We use workload authorization grants.**

The administrator of every authorization server that your agents get tokens from. Workload authorization grants (WAG, in beta) are short-lived JWTs that your server signs for an agent and trades at an authorization server for an OAuth access token, so two parties are involved in each exchange. Before you upgrade, open the `CHANGELOG.md` of the new release and look for changes to grants. Pass whatever you find to each authorization server's administrator. If your MCP servers sit behind three different authorization servers, that means telling the administrator of all three.